Two fields start out blank when the Claude Messages API begins streaming a thinking block: `content_block_start` delivers `{"type": "thinking", "thinking": "", "signature": ""}`. The first field gets its text from the `thinking_delta` events that follow. The second is supplied just before `content_block_stop` closes the block, in an event whose delta type is `signature_delta` (signature shortened here):

```sse
event: content_block_delta
data: {"type": "content_block_delta", "index": 0, "delta": {"type": "signature_delta", "signature": "EqQBCgIYAhIM1gbcDa9GJwZA2b3hGgxBdjrkzLoky3dl1pkiMOYds..."}}
```